**Q: Coming from a setup where every config change meant a new resource ID. With Claude Managed Agents, who actually picks up a change made through `agents.update()`?**

The ID stays the same. In Claude Managed Agents (beta), an `agents.update()` call that changes the agent creates a new version under the existing ID. Who uses that version depends on the session:

- **New sessions that pin no version** use the new version.
- **Sessions created before the update** keep the version they started with.
- **Code that pins a version** keeps using the pinned one until you edit it to name the new version.

Agents listed in another agent's `subagents.predefined_agents` or `workflows.predefined_agents` also stay at their listed version until the listing agent is updated with the list sent again.